A Console Admin API key, which starts with `sk-ant-admin...`, authenticates Claude Admin API calls from the Python SDK once it is stored in `ANTHROPIC_API_KEY`. The default client reads the variable itself, so the key never appears in the code. Only organization members with the admin role can provision this kind of key. With it in place, `client.organization.retrieve()` returns the organization's `id` and `name`.

```python
client = anthropic.Anthropic()

organization = client.organization.retrieve()

print(f"id: {organization.id}")
print(f"name: {organization.name}")
```